# How to look up an event, method, or prop for a Claude Code mod

A mod is a Claude Code plugin that hooks events and calls the mods API through `$`. The names it can use are documented in one type declarations file, `mods/types/claude-code.d.ts`, in the `anthropics/claude-code` repository on GitHub.

**1. Pick the right copy.** The GitHub file may describe a Claude Code version that is newer or older than yours. Claude Code writes a copy into your mod's directory, and that copy holds the declarations for the version you run.

**2. Search with the pattern that fits the name.**

| You want | Search for |
| :- | :- |
| An event | The quoted name, such as `'tool.call'` |
| A hook's `next` argument | `type Next<` |
| A mods API method | Namespace, colon, brace: `fs: {` for `$.fs.write` |
| A render site's props | Site name and colon, such as `AbovePrompt:` |
| An element's props | Element name plus `Props`, such as `ButtonProps` |

If the browser's search misses a name on GitHub, open the raw file and search there.

**3. Read the comment above the entry.** It explains what the event, method, or prop does. An event's entry names the type holding the event's fields, so search for that type next.

**Two events to practice on.** Searching `'telemetry.log'` finds the event that fires when a telemetry record is about to be logged. A hook on it needs the filter shown in `on('telemetry.log', { to: 'collector' }, hook)`, or the mod fails `claude plugin validate`. Searching `'agent.spawn'` finds the event that fires before an agent team teammate starts and before most subagents start. There a hook picks the starting agent's model with `next({ ...e, model })`, although a fork keeps its parent's model.